An interior designer keeps one Claude project per client. While working in the project for a hotel lobby, she asks Claude to find the tile conversation from a different client's project, and nothing turns up. That result follows from the boundaries of Claude's chat search, the paid-plan feature (Pro, Max, Ultra, Team, and Enterprise) that looks through earlier conversations.

Chat search covers all chats outside of projects, or the conversations of an individual project, where searches are limited to that specific project. To find the tile discussion, she opens the project where it took place and asks Claude there. A further limit applies: Claude is designed not to search chats in which it has used her linked accounts in Personal Finance.